**Can anyone grab batch results from the Console?**

*I told our analyst she could simply download our Claude Message Batch results from the Console. A coworker says that isn't guaranteed. Who's right?*

Your coworker is. Downloading batch results in the Console is possible only if your organization's permissions allow it.

The other location is on the batch itself. With the Message Batches API, the Message Batch object has a `results_url` property, and that is where its results are available for download. Expect `results_url` to be `null` in the response you get when the batch is first created; results are ready after `processing_status` turns to `ended`. Since the results can be large, stream them back instead of downloading them all at once.